# Commands and Skills in Claude's Sales Plugin Compared

The Sales plugin in the Claude marketplace offers slash commands, which the user invokes by name, and skills, which activate automatically when relevant.

## The three commands

| Command | Works on | Produces |
|---|---|---|
| `/call-summary` | Call notes or transcripts | Structured summaries with action items and draft follow-ups |
| `/forecast` | A CSV or a pipeline description | Weighted sales forecasts with best, likely and worst scenarios |
| `/pipeline-review` | The pipeline | A health analysis, flagged risks such as stale deals, and a weekly action plan |

Two of the commands concern the pipeline but answer different questions. `/forecast` projects outcomes across three scenarios, whereas `/pipeline-review` examines the pipeline's health and turns that into a plan for the week. `/call-summary` works at the level of calls and what follows them.

## The five skills

| Skill | What it provides |
|---|---|
| Account research | Company intel and key contacts |
| Call prep | Suggested agendas and discovery questions |
| Daily briefings | Briefings with pipeline alerts |
| Outreach drafting | Research-first drafts |
| Competitive intelligence | Differentiation matrices and sales talk tracks |

## Where they meet

Some skills and commands share a subject. Calls are served beforehand by the call prep skill, with its agendas and discovery questions, and afterward by `/call-summary`. The pipeline appears in the daily briefings skill as alerts and in `/pipeline-review` as a weekly action plan.